# Credentials and settings in a Claude Code and GitHub Enterprise Server setup

Claude Code works with GitHub Enterprise Server (GHES), a self-managed GitHub instance, on Team and Enterprise plans. Different tasks draw on different credentials.

The organization's link to GHES is a GitHub App. When an Owner registers it through manual setup, the form collects the app ID, client ID, client secret, webhook secret and private key, along with a display name, the hostname and an optional port. A custom CA certificate and read replica hostnames can be supplied but aren't required.

Developers enter none of those values. After `git clone git@github.example.com:platform/api-service.git` and `cd api-service`, running `claude --cloud "Add retry logic to the payment webhook handler"` is enough. The git remote in the working directory tells Claude Code the hostname, and the cloud session is routed through the organization's configured instance.

A machine's own git credentials matter for plugin marketplaces, the repositories that distribute internal tooling. The CLI and desktop clone a GHES marketplace with them. So does a managed settings entry, which also registers the marketplace:

```json
{
  "extraKnownMarketplaces": {
    "internal-tools": {
      "source": {
        "source": "git",
        "url": "https://github.example.com/platform/claude-plugins.git"
      }
    }
  }
}
```

In each of these cases, every user's machine needs git access to the GHES host.

A personal GitHub Enterprise account is required of whoever adds a marketplace in the claude.ai organization plugin settings. It must be connected to Claude and able to read the marketplace repository. That person must also be an Owner or hold a Claude Enterprise custom role with **Libraries** set to **Can manage**, and the GitHub App must be installed on the repository. The GHES instance is then selected as the source.